**Coverage, review and generation compared in Swagger Contract Testing**

The Swagger Contract Testing plugin, available in the Claude marketplace, has several parts that deal with Pact consumer tests. Two of them share the name `pact-coverage`: one is a skill and the other is an agent. The table sets four parts side by side, as the plugin's listing describes them.

| Part | Kind | What it does |
|---|---|---|
| `pact-coverage` | Skill | Finds what existing Pact consumer tests do not exercise |
| `pact-coverage` | Agent | Runs Pact consumer coverage with whatever code tooling is available |
| `pact-reviewer` | Agent | Reviews Pact consumer tests and provider verification code |
| `pact-generator` | Agent | Writes new Pact consumer tests and provider state handlers |

The coverage skill looks for gaps of four kinds: API operations, status codes, required fields in the request body, and required fields in the response body.

For its part, the coverage agent can use any available code-intelligence or knowledge-graph tool. The examples given are ripwire, codebase-memory-mcp, repowise, graphify and Aider repo-map. Plain Read/Grep/Glob is the other option.

Review asks a different question from coverage. A coverage check reports what the tests leave out, whereas `pact-reviewer` examines the tests that are there, for example by auditing them for best practice violations.

Only `pact-generator` is described here as producing new tests. It can start from existing code, from OpenAPI specs, or from example request/response pairs.